**Uninspectable protocols and sandbox credentials in OpenShell**

Application-layer (L7) scoping cannot bound traffic that OpenShell's L7 proxy is unable to inspect. That is the case for the wire protocols of `/usr/bin/ssh`, `/usr/bin/nc`, `/usr/bin/git` and `/usr/lib/git-core/git-remote-http`. When a policy proposal would let one of them reach a host that has a sandbox credential in scope, a human reviewer has to judge whether that binary can be trusted with the credential. NVIDIA OpenShell's prover, as described in the v0.1.2 policy advisor guide, reports this situation as `l7_bypass_credentialed`.